**How many outcomes does my Python code need to cover after a Claude API call with cache diagnostics?**

Three, for a turn that passed a previous response's `id` as `previous_message_id`. With `r2` as that turn's response from the Anthropic Python SDK:

```python
if r2.diagnostics is None:
    print("No divergence detected.")
elif r2.diagnostics.cache_miss_reason is None:
    print("Comparison still pending.")
else:
    print(f"cache_miss_reason: {r2.diagnostics.cache_miss_reason.type}")
```

The first branch means the comparison found no divergence. In the second, the comparison was still running when the response was serialized, so treat it as inconclusive and look at the next turn. Only the third has a reason to read, through `.type`. Note that `diagnostics` is also `None` when the request omitted the object or sent `previous_message_id` as `None`.